When you tune lifetimes for an Azure workload that federates with the Claude API, first ask which token you mean. If it is the Anthropic access token coming out of the exchange, which the Anthropic SDK renews on your behalf, edit the federation rule: the field is `token_lifetime_seconds`, set to `600` in the Azure example. It says nothing about the Microsoft Entra token. If it is the Entra token going into the exchange, the longest lifetime Anthropic accepts is a property of the federation issuer registered for your tenant, in the field `max_jwt_lifetime_seconds`.